Prefilling means supplying the start of Claude's response so that the model continues from it. Prefilling with an opening curly brace makes Claude skip its preamble and output a JSON object directly. The prefilled text is one character:

```text
{
```

The result is more concise and easier for programs to parse. This behavior is described in the evaluation set of the Claude Cookbook guide on retrieval augmented generation (July 2, 2024), which was written for the Claude 3 and 3.5 models of that time.